**Why an Admin API key does not work for service account calls**

Someone holding only an Admin API key cannot manage service accounts in the Claude API, because that kind of credential is refused by every endpoint under `/v1/organizations/service_accounts`. Even listing service accounts or fetching a single one is closed to such a key. The credential that these beta Service Accounts endpoints do take is an OAuth access token, and it has to have been granted the `org:admin` scope.